Holly Li, product manager for Figma Make, described her firsthand experience with Claude in Anthropic's case study on Figma. She said she had spent 30 hours teaching herself React to build her website. With Claude, she refactored and improved all of that code in a single day, and she added features she had always wanted but couldn't implement herself.